**Q: What does the Inspector panel in the Console show for a Claude Managed Agents session?**

It shows four kinds of information: cost, raw events, per-tool statistics, and per-thread activity. The Inspector panel is part of the Console session viewer for Claude Managed Agents, which Anthropic's August 19, 2026 Claude changelog presents as the way to see where a session's time and money went. Statistics in the panel are broken down by tool, and activity is broken down by thread. The same viewer also has a timeline minimap and a transcript grouped by model request, alongside the Inspector panel.